**Two things need a Claude key: a little desktop tool on my laptop and a bot that the whole team relies on. Same kind of key for both?**

Give them different types of Developer API key. For the desktop tool, which only you run, use a personal key when it asks for one.

The team bot is a shared workload, and it probably runs unattended too. If it has to use a key, give it a service account key. The reason is continuity: a personal key stops working when its owner leaves the organization or is removed from it, while a service account key doesn't stop working when one person leaves. Only organization admins can create service account keys, so you may need to ask one.